Search result content blocks are a Claude API feature that enables natural citations in retrieval-augmented generation (RAG) applications. Tools return search results with proper source attribution, and Claude automatically cites those sources in its responses. The citation quality matches that of web search. For custom knowledge base applications, the feature eliminates the need for document workarounds.